Slides sometimes render with text spilling off the edge in a presentation builder where Claude calls a rendering tool. The developer would like Claude to see the broken slide, so she attached the PNG to the error that the tool throws.

That can't work. `ToolError`, the class that the Anthropic TypeScript SDK's beta tool helpers use to report failures to the model, must be given a string or text blocks, since the Claude API rejects an error result holding any other content. To show the model a picture of a failure, return the image from `run` and don't throw:

```typescript
run: async (input) => {
  const result = await renderSlide(input.slideId); // the app's own function
  if (!result.screenshot) {
    throw new ToolError(`Render failed: ${result.error}`);
  }
  return [
    {
      type: "image",
      source: { type: "base64", data: result.screenshot, media_type: "image/png" }
    }
  ];
}
```

`ToolError`, imported from `@anthropic-ai/sdk/resources/beta/messages`, remains for failures described in words.